Omar's tutoring app shows his own camera without trouble, but when a student turns theirs on mid-lesson, nothing appears. He assumed that remote pictures would show up and disappear without extra code.

The Zoom Video SDK for Web is event-driven, a point that the partner-built Zoom plugin's reference marks as critical. The application must listen for events and render or detach videos accordingly. For Omar's bug, the relevant event is `peer-video-state-change`, which fires when another participant's video state changes:

```javascript
client.on('peer-video-state-change', async (payload) => {
  const { action, userId } = payload;
  if (action === 'Start') {
    const element = await stream.attachVideo(userId, VideoQuality.Video_360P);
    container.appendChild(element);
  } else if (action === 'Stop') {
    await stream.detachVideo(userId);
  }
});
```

The reference also lists `user-added`, `user-removed` and `user-updated` as events an app must listen to in order to render participant videos properly.